**We're moving from the Claude Agent SDK to Claude Managed Agents. Will everything the SDK did for us just carry over?**

Not everything will. Claude Managed Agents (in beta) runs the agent loop on Anthropic's infrastructure, whereas the Agent SDK runs in a process you operate. The price of handing over the loop is that a few conveniences the SDK took care of automatically now belong to your client code. Budget time for five of them: plan mode, output styles, slash commands, `PreToolUse` / `PostToolUse` hooks, and the `max_turns` limit (`maxTurns` in TypeScript). Each has a workable replacement. For example, you count turns yourself, and you put hook logic for custom tools where your client handles `agent.custom_tool_use` events.